**Handover notes for an administrator moving from Claude Platform on AWS to Claude Models on Google Cloud (Anthropic managed)**

You have been automating Anthropic's Admin API, which manages the organization itself, on Claude Platform on AWS. Some habits need to change on the Anthropic-managed Google Cloud platform, where most Admin API endpoints are not offered and Admin API keys don't work.

**Workspaces move to the Console.** On AWS the workspace endpoints work. On Google Cloud, workspaces are managed in the Claude Console.

**Encryption keys get a verify step.** CMEK stands for customer-managed encryption keys. On AWS there is no validate endpoint for an external key: attaching it to a workspace is what validates it, and you could register and attach keys by API or in the Claude Console. On Google Cloud you register, verify and attach the key in the Console.

**Reporting stays scriptable.** Three endpoints remain reachable, all through the organization-level base URL and authenticated with Google Cloud credentials:

- `GET /v1/organizations/analytics/usage` (beta)
- `GET /v1/organizations/analytics/cost` (beta)
- `GET /v1/organizations/usage_report/messages` (legacy usage report)

Grant the caller `roles/claude.admin`. Among predefined roles, it alone carries the permissions these endpoints need; for the two analytics endpoints those are `usageAnalytics.list` and `costAnalytics.list`. With curl, the analytics endpoints also need `anthropic-beta: analytics-usage-cost-2026-08-24` on every request.

**One report is missing.** The legacy cost report, `GET /v1/organizations/cost_report`, is not available on Google Cloud, so cost data comes from the analytics cost endpoint. The legacy usage report is something you gain, since Claude Platform on AWS has neither legacy report. It is not in the SDKs, so call it with raw HTTP.